Anything other than `OK` halts a Docker Compose install of a Claude Enterprise MCP tunnel at the first step of adopting a certificate authority (CA) that setup added, and no CA gets revoked. The question being tested is whether the CA in `data/ca.crt` signed the server certificate in `data/tls.crt`. The answer comes from this OpenSSL 3 command, entered on the first host in the install's deployment directory:

```bash
sudo openssl verify -no-CApath -no-CAstore -CAfile data/ca.crt data/tls.crt
```